On a university help desk, Aiko gets a ticket from the team behind a lecture-scheduling tool. Calls to Zoom for one professor stopped working, and the log shows the number 4741. Aiko needs to explain what happened and what the professor should do.

The partner-built Zoom plugin in Anthropic's knowledge-work-plugins repository has an OAuth skill whose token lifecycle guide covers this code. Zoom OAuth error 4741 is "Token has been revoked", and it means the token was explicitly revoked. The guide describes explicit revocation as an app calling the `https://zoom.us/oauth/revoke` endpoint. After that call, the access token (used to authenticate API requests) and the refresh token (used to get new access tokens) both become invalid immediately.

The listed action for 4741 is that the user must re-authorize, so Aiko asks the professor to approve the tool again.